**Troubleshooting: a custom Claude Code shortcut does nothing**

*Symptom:* You edited `~/.claude/keybindings.json`, but the new shortcut has no effect or the key behaves as before.

*First step:* Start Claude Code with `--debug`. Claude Code validates keybindings and sends its warnings to the debug log. It reports seven kinds of problems: invalid JSON, misspelled modifiers, a space beside `+` in a key string, invalid context names, unknown action names, conflicts with reserved shortcuts, and the same binding appearing twice in one context.

*The key still performs its old action.* Check the spelling of the action name. When the name is not a registered action, Claude Code skips your binding and leaves any default binding for that key working.

*The binding seems not to exist.* Look at the modifier. A string such as `ctl+k` causes Claude Code to ignore the whole binding, and the fix is `ctrl+k`.

*The spelling is right but the binding never fires.* Look for a stray space. Claude Code treats space-separated keystrokes as a chord, a sequence pressed in order, so `ctrl+ k` means `ctrl+` followed by `k`. Nothing you can press matches `ctrl+` by itself. Removing the space repairs the binding.

*The key is Ctrl+H.* This shortcut is reserved and cannot be rebound, since it sends the ASCII backspace byte. If Ctrl+H acts unexpectedly on Windows, the keybindings file is the wrong place to look: how Claude Code reads it there depends on your terminal and on the `CLAUDE_CODE_BS_AS_CTRL_BACKSPACE` environment variable.